**Q: We've pulled Claude usage numbers from the older reports for a long time. I figured I'd switch to the Usage and Cost Analytics API, keep whatever credential we have, and map things over by hand. Anything wrong with that plan?**

Both halves deserve a second look. Credentials for Claude Platform's Usage and Cost Analytics API are documented for each organization type and each platform. Look up the entry that matches your organization type and platform, and confirm that your credential fits before you reuse it.

Mapping by hand from scratch is also unnecessary. Anthropic provides a migration table for moving from the legacy reports to the Usage and Cost Analytics API, and you can use it to guide the change. Remember that this API uses a beta header.